Priya manages laptops for a team of data engineers who let Claude run shell commands in Claude Desktop's Code sessions. She has two goals: commands should reach only a handful of approved servers, and they should change files only in the team's project folders. Her first idea was a wrapper script around the shell.

Claude Desktop already limits shell commands in Code sessions with two sandboxes, and each comes from its own setting. The `allowedEgressHosts` setting produces a network sandbox, which covers her first goal. The `allowedWorkspaceFolders` setting produces a filesystem sandbox, which covers the second. Priya sets both in the configuration she deploys.

She also needs to look at whether her organization uses Claude Code managed settings. Those settings can replace the sandbox and other policy values that Claude Desktop supplies, so the limits a session ends up with may come from there instead.